**`find` (Claude Messages API browser toolset)**

`find` is the browser toolset action in the Claude Messages API that locates page elements from a natural-language description. The description goes in the `query` string, for example "search bar" or "add to cart button". It returns up to 20 matches, with element references that identify the matched elements. A `tab_id` is also accepted and is optional. A minimal `BrowserFindInput` looks like this:

```json
{"query": "search bar"}
```